A QA analyst thinks Claude's odd answer came from something a tool handed back. He wants to see exactly what the model received, including on failed runs, without re-running the job.

On OpenTelemetry tool spans from the Claude API and the Anthropic SDK, `anthropic.tool_result.content`, an attribute marked Content, holds the `content` of the tool result that goes back to the model. It is a JSON string containing an array of content blocks, so his parser can always expect an array:

- A string `content` becomes an array with one `text` block.
- On the Messages API's spans, a server tool result that is a single object, such as a `code_execution_result`, becomes an array with that object.

Error results are included too. The exception is Managed Agents when the connection to the MCP server failed.